Two engineers at a developer-tools company disagree over whether tightening reply length makes their pull-request agent cheaper. They want measured numbers.

Anthropic tested `max_tokens`, the cap on one response, on an internal repository-task benchmark: one attempt per task, default effort on the Messages API, list prices.

| Model | `max_tokens` | Attempts ended by the cap | Solved | Cost per solved task |
| --- | --- | --- | --- | --- |
| Claude Opus 5.5 | 16,384 | 25% | 57.6% | $5.38 USD |
| Claude Opus 5.5 | 64,000 | 0% | 75.6% | $5.38 USD |
| Claude Fable 5.2 | 16,384 | 85% | 20.3% | $27.96 USD |
| Claude Fable 5.2 | 64,000 | 2% | 77.4% | $24.42 USD |
| Claude Fable 5.2 | 128,000 | 0% | 78.2% | $24.52 USD |

The tight cap solved fewer tasks and saved nothing per solved task. Rows at 16,384 average two runs; the others are one run each. The models were measured in separate runs, so compare caps only within each model.